**Why a 2026-07-28-only client cannot reach the Kotlin weather server**

Suppose an MCP client implements Model Context Protocol version 2026-07-28 and no other version. It cannot connect to the weather server built in Kotlin from the "Build an MCP server" tutorial. A connection becomes possible when the client supports version 2025-11-25 as well. The reason lies in the library under the server: the latest stable release of the MCP Kotlin SDK supports protocol version 2025-11-25, and the Kotlin weather server uses that version.